Daloopa is a plugin listed in the Claude marketplace, at claude.com/marketplace/plugins/daloopa. Its listing describes it as "Financial analysis skills powered by Daloopa's institutional-grade data," and the phrase "institutional-grade" is the listing's own description of that data. The page carries an "Add to Claude" link and, under the heading "What's included," names the skills that come with the plugin.